**Q: Claude Code won't let Claude write to a settings file because `permissions.blockWritesOutsideWorkingDirectories` is on. I assumed `/add-dir` on that folder would fix it. What actually works?**

Running `/add-dir` doesn't help here. After you add the directory of a file such as `~/.claude/settings.json`, Claude Code refuses the write on the grounds that the file is a settings file.

You have two options. If you only need to change a setting, open the settings file and make the edit yourself. If you want Claude to be able to edit settings files again, remove `permissions.blockWritesOutsideWorkingDirectories` from every settings file that sets it, then restart Claude Code. Both parts of the second option matter: check all of your settings files rather than just one, and do the restart after removing the setting.